**Credential rules in the Sentry triage quickstart's skill.md**

The skill.md file of the Sentry triage quickstart (`managed-agents/sentry` in Anthropic's claude-quickstarts repository) sets two prohibitions for handling credentials. Claude Code's credential files are never to be inspected or copied. A Sentry token is never to be placed in `.env`, in the shell environment or in the agent prompt. Ownership is already settled: Claude Code owns the credential of its Sentry plugin, and the Managed Agents vault owns the credential that the scheduled agent uses.